`forceLoginMethod`, the Claude Code key that restricts which kind of account users log in with, is one half of the setup for keeping developers' claude.ai logins inside a single organization. Set it in managed settings, the settings your organization deploys, and pair it with `forceLoginOrgUUID`, which lists the Anthropic organization those logins must belong to. In `managed-settings.json`:

```json
{
  "forceLoginMethod": "claudeai",
  "forceLoginOrgUUID": "xxxxxxxx-xxxx-xxxx-xxxx-xxxxxxxxxxxx"
}
```